Both of Anthropic's setup options for Amazon S3 customer-owned storage, the CloudFormation template and the Terraform file, configure the IAM roles for one encryption key. Neither has a supported way to use another. Under Enterprise Frontier Safeguards (beta), this matters when a bucket's default key has changed. For a setup whose roles have fixed names, such as `anthropic-efs-ingest`, don't register the same bucket again. Create a new bucket with the setup file instead.